At an accounting practice, partner Femi wants a person to sign off on every step Claude takes during a task, down to each file edit. He has been reminding juniors in team meetings not to hand that decision to Claude.

An admin can make it a rule. Among the settings that apply to the new unified Claude experience (Chat and Cowork unified, available on Enterprise plans) is Allow "Automatically approve" mode, located in Organization settings. Turning it off means users can't let Claude approve actions on its own. The user has to approve each action, whether it is using a tool, editing a file, or browsing a website.

Femi's admin should also look at Allow "Skip all approvals" mode. That separate setting controls whether users can let Claude act without asking, and in the unified experience it applies to scheduled tasks and the built-in browser.